Samira reopens a research prototype that has been idle since mid-2024. It calls Claude on Google Vertex from TypeScript and is pinned to version 0.4.0. Her wish list has three items: make beta message calls, measure how large a prompt is instead of guessing from character counts, and let the model reason before it answers.

The Anthropic TypeScript Vertex SDK added these across three consecutive feature releases. Version 0.5.0 (2024-10-22) introduced `beta.messages.create()`, the beta method for creating messages. Version 0.6.0 (2024-12-17) brought token counting, which replaces her character-based estimate. Version 0.7.0 (2025-02-24) added claude-3.7 together with support for thinking. Since 0.4.0 predates all three, none of them is in her prototype. Samira needs to go at least as far as 0.7.0, the release in which the last of the three arrived.